**Q: Back in early access I put `CLAUDE_CODE_ENABLE_FUNCTION_HOOKS=0` in my environment to keep mods off. That still works, doesn't it?**

Not anymore. Claude Code v2.1.287 and later ignores `CLAUDE_CODE_ENABLE_FUNCTION_HOOKS`, so a value of `0` doesn't keep mods off, and you should remove the variable. Mods, the plugins whose event handlers run inside Claude Code, are on by default. To stop one mod, disable or uninstall its plugin from the **Installed** tab in `/plugin`. To stop all the mods you installed for one session, start with `--safe-mode`, which also disables your other customizations. To stop them beyond one session, set `"disableAllHooks": true` in `~/.claude/settings.json`. That also stops your settings hooks and custom status line, leaves what your organization manages running, and can be overridden by a project settings file.